**Comparison: raw audio delegate and audio controller in the Zoom Meeting SDK for Windows**

Two different audio interfaces appear in `zoom-meeting-sdk-windows`, a skill in the partner-built Zoom plugin for Claude. One hands the application the audio data itself. The other reports changes in users' audio status and offers actions such as muting.

| | Raw audio | Audio controller |
|---|---|---|
| Interface to derive from | `IZoomSDKAudioRawDataDelegate` | `IMeetingAudioCtrlEvent` |
| Object that takes it | `IZoomSDKAudioRawDataHelper` | `IMeetingAudioController` |
| Registration call | `subscribe` | `SetEvent` |

For raw audio, the program includes `<rawdata/rawdata_audio_helper_interface.h>` and defines a delegate class, which the skill names `ZoomSDKAudioRawDataDelegate`. It then subscribes an instance:

```cpp
IZoomSDKAudioRawDataHelper* audioHelper = GetAudioRawdataHelper();
audioHelper->subscribe(new ZoomSDKAudioRawDataDelegate());
```

The delegate in the skill overrides two callbacks. `onMixedAudioRawDataReceived(AudioRawData* data)` carries PCM audio with all participants mixed together, and `onOneWayAudioRawDataReceived(AudioRawData* data, uint32_t node_id)` carries audio from a specific participant. To keep the mixed audio, the skill's example opens `audio.pcm` in binary append mode and writes `data->GetBuffer()` with the length given by `data->GetBufferLen()`.

On the controller side, the skill's listener class `MyAudioListener` overrides `onUserAudioStatusChange(IList<IUserAudioStatus*>* lst)` and must implement the other required methods too. With `audioCtrl` pointing to the audio controller, registration and use look like this:

```cpp
audioCtrl->SetEvent(new MyAudioListener());
audioCtrl->MuteAudio(userId, true);
```

An application that wants to save what was said in a meeting uses the delegate, while one that wants to mute a participant calls the controller.